**Should I tear down my scheduled `axt-verify` job once our org stops using Access Transparency? It seems like there'd be nothing left to check.**

Leave it running. Access Transparency's transparency log (in beta) is the signed, append-only record of your organization's Access Transparency events, and Anthropic deletes none of it when you stop using the feature. The Compliance API endpoints you read today go on serving the log, and it remains verifiable, so `axt-verify`, Anthropic's open-source verifier, should carry on as before.

If you enable Access Transparency again at some later point, you do not get a second log. The original one continues, and consistency proofs, which show that a newer checkpoint extends an older one, span the time when the feature was off.